An audit that treats every listed ID as an active plugin in Slack can overcount, because some IDs may point to plugins that don't load for Claude, such as ones that were deleted. A script that edits the list is allowed to send those entries back in its update request. The list in question is the `plugin_ids` field of a Claude Tag Bundle, the object that loads plugins in the Slack channels and workspaces it's attached to. It is read and written with the Claude Tag API, currently in beta for Claude Enterprise organizations only.